**Q: Our app shows a generic spinner while Claude figures out what to do, and it looks frozen. Can we tell users which tool is being used any earlier?**

Use streaming in the Messages API. With streaming, your application can show which tool Claude chose as soon as the tool's name arrives, so the interface has something specific to display at that moment.

A frozen spinner is one of the common problems developers meet once basic tool use works. The Claude Academy course "Tool use with the Messages API" covers streaming among its techniques for tool use that already runs. You write no code on the course page, so you apply the technique to your own app afterwards, which requires an API key from a Claude Console account.